A drawing that carries no revision, or a change the customer describes as pending, is something the plant needs to ask about. The Claude for Manufacturing quoting chain writes such points up, along with the other open questions, as email text ready to send. Sending is left to the estimator at an approval point called Gate 1, and nothing goes to the customer from the chain. This drafting is step 4 of the `rfq-to-quote` skill.